Elena runs surveillance for a mortgage servicing team and has lost hours matching records between systems, where a building, its loan and the deal holding that loan each carry unrelated labels. She wants to know whether an AI connector would leave her with the same matching chore.

TreppMCP, Trepp's connector on the Claude marketplace, is designed with shared structure. Every one of its tools uses a consistent schema, that is, a common data format, along with common identifiers that link property, loan and securitization data together. Trepp says this lets multi-step workflows compose naturally and lets results reconcile across domains. For Elena, the identifiers are the important part: they are what connects a property record with its loan and with the securitization data, so one step's results can line up with the next.